**Hard limits to enforce before sending `search_result` blocks**

*Writing a pre-send validator for our Claude API wrapper. What can go inside a search result, and where may one appear?*

Two structural rules belong in it. A `search_result` block, which passes your own retrieved content to Claude so it can be cited, accepts only `text` blocks in its `content` array. Images and other media are unsupported there.

Placement is the second rule. These blocks are valid only on the user side: directly in a user message or nested in a tool result. An assistant message carrying one is rejected.

```json
{
  "type": "search_result",
  "source": "https://example.com/article",
  "title": "Article Title",
  "content": [{ "type": "text", "text": "Plain text only." }]
}
```

Managed Agents is narrower than the Messages API and accepts the blocks only in tool results.